**`invalid_request_error`, `not_found_error` and `request_too_large` in Managed Agents**

These three values of the inner `error.type` field come from Claude Managed Agents endpoints (beta), each with its own HTTP status:

| Error type | Status | Meaning |
|---|---|---|
| `invalid_request_error` | 400 | The request was malformed or lacked required parameters |
| `not_found_error` | 404 | The requested resource doesn't exist |
| `request_too_large` | 413 | The request body is over the maximum allowed size |

All three arrive in the standard Anthropic API error body, with `type`, `error` and `request_id`.